Family-history searches can wander, so the maker of a genealogy app built a watchdog that kills any agent run after twenty minutes. What he actually cares about is cost, and elapsed time is only a rough proxy for it.

Claude Managed Agents (beta, header `managed-agents-2026-04-01`) has a direct spending cap called `budget` (`Budget` in C# and Go). Set it on each session and on each deployment, and size it to what you expect a run to cost.

The unit matters: a budget's amount is in cents. An amount of "500" is $5, so a developer who expects $3 runs and enters "3" has set a cap of three cents, when he meant "300". A webhook alert for sessions that reach their budget lets him know when the cap has been hit.